**My Claude Pro charge lands a few days before payday. Can I move it to a later day of the month?**

There's no direct way to change the billing date of a web-purchased Claude Pro, Max, or Ultra subscription. The workaround is to unsubscribe from your current plan and then resubscribe on the date you prefer, which starts your new monthly billing cycle on that date. Check one thing first: if you have unused limit resets, use them before your plan ends. Anthropic can't guarantee that they'll still be available when you resubscribe.